Suppose a Windows device shows a single installed Claude Desktop package, that package is provisioned, and your offline package for Claude Desktop on third-party (3P) has a newer `Version`. Nothing should be removed in this case. Everyone who is signed in quits the app with **☰ > File > Exit**, and you back up the data of every user. The new version appears for each person at their next Windows sign-in, once you have provisioned it with `Add-AppxProvisionedPackage -Online -PackagePath <path to offline .msix> -SkipLicense`.